Kwame, a data engineer at a publishing house, opens the Claude Academy course "Introduction to Evals" expecting a ready-made file that he can fetch and point at his prompt. He searches the lessons for a download link and finds none.

Nothing is missing: the course offers no script to download. It teaches evals, tests on your own cases that give you a number to decide from, by having learners read the work of Meridian, a fictional engineering consultancy. In three of the four main lessons, the exercise is to find the line of Meridian's code, prompt, or workflow file that does each job. Afterwards, learners build their own eval the same way. Kwame should therefore plan to study Meridian's files inside the lessons and then write the eval for his own prompt himself.